**A 400 error when nesting coordinating agents**

Suppose a developer wants a top agent to delegate to a team lead, which in turn delegates to its own workers. Claude Managed Agents (beta) rejects that design: saving the top agent, by create or by update, returns a 400 validation error because the team lead has `multiagent` set. Delegation goes only one level deep. The restriction holds for both lists of saved agents in the `multiagent_20261001` type (not offered on Amazon Bedrock), namely `subagents.predefined_agents` and `workflows.predefined_agents`.